**Network events: forwarded requests versus relayed GitHub traffic**

Network events for a self-hosted Agent Proxy, Anthropic's records of outbound Claude Tag requests, differ by how the traffic travels. If the proxy forwards a request, the event has no response status and no body. If the proxy relays GitHub traffic to Anthropic, the event adds the response status and up to the first 4 KB of both the request body and the response body. Anthropic strips common secret patterns from those bodies, and removes the credential values it added from the response body, but only on a best-effort basis.